An opening cash balance for a forecast has to come from somewhere that actually holds bank or cash balances. One ledger supported by the cash-flow-snapshot skill in Anthropic's small-business plugin holds none whatsoever, so Claude must never take the starting balance from it, even though it provides read-only receivables and payables data for the businesses that use it. That ledger is MYOB.